Create a plugin and Create a version, the upload endpoints of the Claude Plugins API, accept no `Idempotency-Key`, and neither does any other endpoint of that API. Sending an upload twice can therefore store the same files twice, and a single version cannot be deleted afterward. The response to a failed upload should be used to work out whether it was stored before any resend. Those checks are reads, which means the API key needs a read scope in addition to `write:plugins`.